`make update-runtime-env` is the Makefile target in the archived Long-Horizon Coding Agent Demo that updates environment variables on the AWS Bedrock AgentCore runtime:

```bash
make update-runtime-env
```

It replaces all of the runtime's variables. A new variable added somewhere else but left out of this target is silently wiped. The repository's ONBOARDING.md guide reports that this caused a cascade of failures (issues #5-#13), and it tells developers to always add new variables to both `launch` and `update-runtime-env`.